A scientist who can set aside roughly 3 hours and wants a structured way to learn an AI-fluent approach to work can find that in a 40-lesson program on Claude Academy. Anyone hoping for a completion badge should know that this program awards none. The program's name is AI Fluency for Scientists, and it carries a beta label.